**How to install routines with the oncall-kit (Phase 4)**

These steps follow Phase 4, Install, of the oncall-setup skill in Anthropic's oncall-kit repository, an unmaintained reference implementation of a Claude-assisted on-call. Routines are the standing work that runs in the team's Slack channel, and this phase only works from that channel.

1. Complete the connectivity checklist, which is a human's job. Run the invite in the on-call channel and in each alert channel to be watched:

```
/invite @Claude
```

   An Owner also adds the repo to the channel's access bundle.

2. Prove the connection from the channel by asking this question, then have Claude read `ONCALL.md`, the team's policy file, back:

```
@Claude what can you access from this channel?
```

   If the repo can't be read, setup stops here, because routines pasted against a repo the channel can't reach fail silently. Once the check passes, the "channel connectivity: unverified" gap in `STACK.md`, the file that maps capabilities to connected tools, is cleared.

3. Have Claude generate the routine messages from `templates/routines.md`, filled in with real channel names, cadences and `STACK.md` bindings. The order is handoff (read-only), morning sitrep (read-only, if chosen), alert investigation (posts diagnoses), and weather (opt-in and event-gated, if chosen in the interview phase).

4. Paste each routine into the channel yourself. Routines belong to the channel and its members, so the skill does not let Claude install standing work for a team that hasn't seen exactly what it says.

5. Finish at the final gate. Claude confirms each installed routine by listing the channel's standing work back. It reminds the team to edit a routine in-channel to change when or where it runs, and to PR the repo to change how it works or its policy.